**Borrowed Test Vectors in Anthropic Sandbox Runtime**

Anthropic Sandbox Runtime (`srt`), kept in the GitHub repository anthropics/sandbox-runtime, enforces filesystem and network restrictions on arbitrary processes at the OS level without requiring a container. Its network filtering is proxy-based, and the proxy has a re-signer for AWS Signature Version 4, abbreviated SigV4.

The reference data for testing that re-signer did not originate in the repository. The directory `test/fixtures/aws-sigv4-suite` holds a subset of `aws-sig-v4-test-suite`, the official AWS Signature Version 4 test suite. The files are vendored, meaning copied into the repository, and they were taken from the copy of the suite that boto/botocore ships at `tests/unit/auth/aws4_testsuite`. The licence is the Apache License 2.0, and the fixtures' README refers readers to NOTICE for it.

The fixtures are used by `test/sandbox/aws-sigv4.test.ts`, whose purpose is to pin the proxy's SigV4 re-signer, that is, to hold its behaviour to the results the suite expects.

The suite is organised into test vectors. A vector is one case, stored in its own directory as an input and a set of expected outputs. The input is `<name>.req`, the raw HTTP request to sign. Four files record expected results: `<name>.creq` for the canonical request, `<name>.sts` for the string to sign, `<name>.authz` for the Authorization header and `<name>.sreq` for the signed request. The last of these, `.sreq`, is present in each directory but is not consumed by the repository's tests.